Mail and documents can be opened to Claude by way of an Entra app that belongs to the customer, with tenant allowlisting available. As of June 22, 2026, GCC High/DoD endpoints had beta support. Anthropic provides this access through the Microsoft 365 connector, part of Claude Desktop for organizations on AWS, Google Cloud, and Microsoft Foundry.